**How do I get background sessions from Claude Code's agent view to run in fast mode, and how can I tell it's really on? I've been looking at the header.**

The header is the wrong place to look. The hint under the dispatch input, the box where you type new tasks, shows whether new sessions get fast mode.

Setting it up takes two steps in that input. First use `/model` to pick a model that supports fast mode, then enter `/fast on`. Typing `/fast off` turns it off again. A session you dispatch starts in fast mode only if fast mode is available to you, so check the hint after entering the command. `/fast` requires Claude Code v2.1.299 or later, and agent view (`claude agents`) is in research preview.